Before a plan limit is actually reached, Claude gives the user advance notice. If a percentage is available, the notice reports how much of the allowance is gone, in a form such as "You've used X% of your weekly limit." Without a percentage, it reads "Approaching session limit" or "Approaching weekly limit." All of these are Claude's usage limit warnings, and they appear when any limit on the user's plan is getting close.